Caylent, an AWS cloud consultancy, reported results with Claude beyond its flagship Arborgold migration. It completed database migrations 58% to 82% faster across four additional customer engagements. One of them, for a global enterprise SaaS customer, ran 58% faster and eliminated $600,000 in annual licensing. In cloud operations, Caylent reported expediting 70% of remediation work and cutting mean time to resolution by 40%.